A quality lead at a chatbot company keeps learning about agent mistakes from customers, and he wonders how other teams find them first. Delight.ai's answer was to build its own test tooling with Claude Code. Clara Park, a software engineer on Sendbird's AI/ML team, put it this way: "We've essentially built our whole debugging and regression testing workflow on Claude Code. It lets us test agents at scale and catch issues before they reach customers, which we couldn't really do before." Anthropic's case study reports that every Delight.ai customer deployment is regression-tested through that internal tooling. In practice this means two tools, a conversation debugger for problems in production and a regression tester that generates conversations and runs them at scale before an agent goes into production.